**Worked Example: Sharing a Remote Control Session from a Pro Plan**

Dana has a Pro plan and wants to show a friend how Claude Code tracked down a bug in a Remote Control session that worked with files on her laptop. The project lives in a private GitHub repository that her friend can't access.

She first considers the audience. Pro, like Max and Ultra, offers two visibility options: **Private** and **Public**. With **Public**, anyone who holds the link and is signed in to claude.ai may be able to open the session, not only the friend she sends it to.

Earlier, Dana had turned on **Require repository access to view your shared sessions**, a toggle that is off by default on these three plans. It limits shared *cloud* sessions to recipients with access to each session's private repositories. This is a Remote Control session, so people without repository access may be able to open the link anyway. She can't rely on the toggle here.

Next she checks the session's content. In a Remote Control share, recipients can see the contents of files Claude read on her computer during the session, even files outside the folder the session began in. They can also see text and screenshots of pages Claude opened through the Claude in Chrome extension, including sites where she is signed in. Claude read one configuration file in a neighboring folder and opened no browser pages, and Dana finds nothing in that file she needs to hold back.

With the check done, she selects **Share** at the top of the session, chooses **Public**, selects **Copy link**, and sends the link.